**`store.username` and `store.password` in the Claude apps gateway**

`username` and `password` are optional fields of the `store` block, the part of `gateway.yaml` that connects the Claude apps gateway to PostgreSQL. `username` overrides whichever user appears in `postgres_url`. `password` holds the database credential, accepts any characters, and takes precedence over credentials written in the URL. Prefer `password` to embedding the credential in `postgres_url`, because the secret then stays out of the URL.

```yaml
store:
  postgres_url: ${POSTGRES_URL}
  username: ${POSTGRES_USER}
  password: ${POSTGRES_PASSWORD}
```